A fitness app company moved its workout-plan agent from a single host to a cluster, and the old rescue script now finds nothing. It searches volume names for the session ID, which worked before the move.

The naming scheme differs between deployments of self-hosted Claude Managed Agents. On Kubernetes, the volume that holds a session's `/workspace` files is named after the sandbox:

```
workspace-<sandbox-name>
```

The session ID is part of the Docker Compose pattern, `<project>-ws-<session-id>`, which the script was written for. On the cluster, the script needs the name of the session's sandbox and puts `workspace-` in front of it. With the right volume identified, mount it read-only, or copy from the pod if it still runs. In both cases, use `tar` or another tool that doesn't follow symbolic links.